**I'm new to GKE and doing a fresh install of the latest self-hosted Claude Managed Agents release. In what order do I set up the sandbox add-on?**

Start with the cluster version. If possible, upgrade it to GKE 1.36.3-gke.1767000 or later. Next, enable the Agent Sandbox add-on:

```bash
gcloud beta container clusters update <cluster> --enable-agent-sandbox
```

Someone may have enabled it already. In that case, check whether you need to migrate, and do so even when the cluster has no sandboxes at all.

Should the cluster have to remain on an earlier version, hold automatic GKE upgrades, because before 1.36.3-gke.1767000 an automatic upgrade can break sandboxes. Install Claude Managed Agents, then migrate your sandboxes before that hold ends.